The estate-and-tax-brief skill belongs to Claude for Financial Advisors, a Claude Cowork plugin for financial professionals. It prepares a meeting-ready estate and tax brief for a household. The brief opens with what was discussed and actioned since the last meeting, as recorded in the firm's CRM (customer relationship management system), which can be Wealthbox, Redtail or Salesforce. The skill also pulls in the household's estate plan.